Before any setting in a corporate practice profile is changed, Claude is instructed to load what is already recorded there. The plugin-specific settings are in `~/.claude/plugins/config/claude-for-legal/corporate-legal/CLAUDE.md`, and the shared profile is one level up, in `~/.claude/plugins/config/claude-for-legal/company-profile.md`. Reading both files is the opening instruction of `/corporate-legal:customize`, the profile-editing skill in the corporate-legal plugin from Anthropic's GitHub repository anthropics/claude-for-legal.